**Q: I've just become a maintainer of an official MCP SDK, which is exciting! Do I need to apply separately to join the SDK Working Group?**

Maintainers of any official Model Context Protocol SDK are members of the MCP SDK Working Group by default, so membership comes with your role. The group's members are the maintainers of each official SDK as recorded in two places: MAINTAINERS.md in the modelcontextprotocol/modelcontextprotocol repository, and the corresponding roles in the modelcontextprotocol/access repository.

As for decision rights, the authority to approve a WG Member lies with WG Member sponsors. That differs from decisions such as SDK tier advancement, which the group makes by consensus.